**`message` in a Managed Agents error is not a conflict signal**

`message` is the human-readable string inside the `error` object that Claude Managed Agents (beta) endpoints return on failure. Its text can change, so it must never be used to detect a conflict, meaning a request that clashes with a resource's current state. Conflict handling should look at the HTTP status of the response and act when that status is 409.